**Export rights on shared docs in Claude Docs**

Export in Claude Docs isn't limited to a doc's owner or its Editors. People can export most docs that are shared with them at any access level, meaning Viewer (read), Commenter (read and comment), or Editor (read, edit, and comment). This includes people invited from outside the organization. Three groups are asked to confirm each export: Viewers, Commenters, and people from outside the organization.